**Q: Can my team influence how Claude Security judges importance, or does it work only from the code? My guess is that what we tell it counts for something.**

Your guess is right. In its October 21, 2026 changelog entry for the Claude Security beta, Anthropic wrote: "The context your team adds helps it decide what matters." So Claude Security, which in that version follows repositories as the code changes and stays on each finding until it is fixed, uses context supplied by the team as an input when it weighs what is important. Anthropic's wording is that the context "helps" with that decision. The version in question was released in public beta for Claude Enterprise customers.